**Removing an Admin or Billing role and the billing email**

Removing an Admin or Billing role in the Claude Console does not automatically update the billing email held in Anthropic's payment processor. The role change and the billing email are handled separately. To modify the primary billing email address, or to add additional billing contact emails, contact Anthropic's Support Team; instructions are at https://support.claude.com/en/articles/9015913-how-to-get-support.